**Q: My manager wants a simple adoption dashboard for Claude Code in Google Cloud Monitoring, and I've never built one. What usually goes on it?**

A typical adoption view shows three basics: active developers, the number of sessions over the last 24 hours, and total tokens consumed. It also shows blocked requests, meaning requests stopped when developers hit the spend caps enforced by the Claude apps gateway, the self-hosted service that sits between Claude Code and Claude on Google Cloud.

Anthropic suggests pairing the blocked-requests metric with the ticketing system you already use. That gives developers who reach their cap a workflow for requesting an increase.